Tom owns a bike repair shop and is hiring a mechanic. Watching Claude work through a website step by step, he asks why it couldn't put the offer letter at a web link and let the signing service fetch it.

The job-post-builder skill in Anthropic's Small Business plugin rejects that shortcut. The skill states that the DocuSign API does not accept file uploads and takes documents only from an existing account template or a URL it can fetch without credentials. An offer letter names a person and states their pay, so hosting it at a publicly reachable address to satisfy the connector is, in the skill's words, "not an option at any convenience."

That is why Phase 6 is written as a browser UI flow. The file is uploaded from the user's own logged-in DocuSign session, and nothing is ever published.